Five cost-versus-intelligence levers apply to a single Claude model on Claude Platform: model choice, effort, re-running failures at a higher setting, budgets and caps, and an elapsed-time clock. Unlike free wins such as prompt caching, which cut spend without touching quality, these levers decide where the model lands between cost and intelligence. The order of work depends on the model in use. When it has a newer version, test that upgrade before anything else. When it does not, begin with an effort sweep, comparing effort levels on the model already running.